An expensive Claude Code session is not necessarily a bad one, since such sessions generally come from power users and often deliver high value. Waste tends to show up elsewhere, in the long middle of heavy spenders: someone runs a daily routine on Fable when Sonnet can easily handle it, or a scheduled task nobody cares about any longer continues automatically. That view, and the resulting advice to guide developers and avoid arbitrary caps, is Anthropic's, set out in "Manage costs and demonstrate ROI for Claude Code on Google Cloud".